An advisor's `model` setting names the model that acts as advisor in the advisor tool, a beta feature of Claude Platform. The permitted values depend on the executor model. With Claude Mythos 5.2 as executor, exactly two values qualify: `claude-mythos-5-2` and `claude-fable-5-2`. Update this setting together with the executor's model name when migrating from Claude Mythos 5, since it is a second model name in the configuration.